**Worked example: a shelf bracket in Claude 3D Builds**

Anthropic introduced Claude 3D Builds on Dec 21, 2026, in a changelog entry for individual accounts headed "Introducing Claude 3D Builds, now in beta." With the feature, a user describes something they want to make, and Claude designs a 3D model that the user can then refine, test, and build. A hypothetical shelf bracket shows how testing and export fit together.

Suppose a user describes the bracket and Claude produces a model of it. Before making anything, the user turns to the stage that Anthropic calls "Try it," which has two tools. A simulation shows how the design behaves. A stress test gives an early estimate of where a part might bend or break.

A bracket holds weight, so Anthropic's warning applies directly: "It's an estimate, so test anything that holds weight or affects safety in real life too." Even if the stress test raises no concern, the user should still test the physical bracket.

To produce that physical part on a 3D printer, the user exports the model as an STL or a 3MF file, the two formats Claude 3D Builds offers for 3D printing. If the user instead wants to continue in other CAD (computer-aided design) software, the export to choose is a STEP file.